Four conditions make two reporting periods comparable when checking that a Claude API cost change saved money: one API supplies both, the bucket width matches, each period starts and ends on a bucket boundary, and `ending_at` is no later than a `data_refreshed_at` already observed. The comparison happens after cutover, the switch of production to the new configuration. It also depends on being able to attribute the traffic, which a shared key can prevent. Meeting all of this confirms the savings in the usage and cost reports.